**Q: I modeled `control`, `action` and `status` on Compliance API Security posture activities as strict enums, built from the values I've seen. Good practice?**

Strict enums are a problem if an unlisted value makes the handler reject the record. An Activity Feed handler should pass through field values it doesn't recognize, just as it passes through unknown activity types.

Here is an excerpt from an `org_security_control_attestation_updated` activity:

```json
{
  "control": "directory_sync_enabled",
  "action": "attested",
  "status": "accepted_risk"
}
```

`control` names the security control, `action` says what happened to its attestation (a person's recorded statement about the control), and `status` is the attestation's value. These are single examples, and the Security posture events reference lists more. Keep special handling for the values you know, and forward the activity when a value falls outside your list.